The Velocity for Shopify plugin for Claude handles several setup tasks in Velocity, a Shopify app for B2B brands that sell through sales reps. It is used to add reps and update them, and to give reps Rep Portal access. It also assigns customers and companies to reps and sets up commission programs.